**Q: I have three wins and one slipped deadline to report this week. I was thinking wins first to soften people up, then the slip at the bottom. How does Anthropic's product-management plugin order this kind of thing?**

Its stakeholder-update skill would put the slipped deadline first. The guidance reads: "If there is bad news, lead with it. Do not hide it after good news." This follows from what the skill calls the most common mistake in stakeholder updates, burying the lead, which means placing the key point somewhere other than the top. An update should start with the most important thing, so in your case the three wins would come after the slip.